**Q: Are projects covered under the BAA on Claude Enterprise?**

Projects in chat are. They count as Eligible Services under versions of Anthropic's Business Associate Agreement (BAA) accepted after December 2, 2025. The usual Claude Enterprise prerequisite holds: a Primary Owner must have activated HIPAA compliance under "Data and privacy" and accepted the BAA.

That coverage applies to projects in chat only. Projects in other products are not covered, even if they are accessible in your organization. A member being able to open a project somewhere outside chat therefore tells you nothing about BAA coverage, and what decides it is the product the project lives in.